Businesses that want to build and scale generative AI-based applications can reach leading foundation models through an API offered by a fully managed service meant to make that work easier. That service is Amazon Bedrock. Anthropic characterized it in these terms on August 23, 2023, when it announced that its Claude 2 model could be used by customers there.